**Q: My script reads webhook creation events from Claude's Compliance API, and the `url` field comes back blank every single time. Is this a bug, or am I parsing it wrong?**

Neither. In the `platform_webhook_endpoint_created` activity, which `GET /v1/compliance/activities` returns when a webhook endpoint was created, `url` is always empty. The endpoint's destination URL is not recorded, so there is nothing for your script to extract. Identify the endpoint through `webhook_endpoint_id` instead, a tagged ID such as "wep_01HX...". With other fields trimmed, the activity looks like this:

```json
{
  "type": "platform_webhook_endpoint_created",
  "url": "",
  "webhook_endpoint_id": "wep_01HX..."
}
```

Key your records on `webhook_endpoint_id`. The activities for updating and deleting an endpoint, and for rotating its signing secret, carry the same field.